Two checks belong in the code that handles an approved Claude Platform OAuth (beta) redirect. One confirms that the returned `state` is the value the app sent. The other confirms that an issuer value exists and reads exactly `https://identity.anthropic.com/users`, so a missing issuer fails the check just as a wrong one does. The endpoints run on `auth.claude.com`, but that host is not the expected issuer. The issuer arrives in the `iss` query parameter, next to `state` and `code`, and the app trades `code` at the token endpoint, `https://auth.claude.com/v1/oauth/token`.